"No explanation printed, so we're clean," reads the ticket for an aquarium-care assistant on Claude Fable 5.2. The tester had replayed saved chats in streaming mode and seen no line describing a cause.

That conclusion doesn't follow. The tester ran `drop_block_probe.py --stream`, the replay script of the `/claude-api preserved-thinking-migration` workflow. Its "why:" line is printed from the `anthropic-thinking-prefix-mismatch` response header, which Anthropic has not published and which can be missed on streamed responses. An absent header, or a missing "why:" line, means "no diagnosis", not "no break": preserved thinking may still have dropped `thinking` blocks whose earlier conversation was edited.

To settle it, the tester diffs consecutive requests with `prefix_diff.py` and reads `input_transformations`, which the Claude API returns under the `thinking-binding-controls-2026-08-01` beta header. There, `[]` means that nothing was dropped and nothing failed.